**Q: My Zoom RTMS media handshake came back fine, so I figured the "ready" message should go out on the media socket too. Isn't that where it belongs?**

It belongs on the signaling WebSocket, not the media one. The Zoom plugin's manual RTMS example (anthropics/knowledge-work-plugins) follows this order. When the signaling handshake response (`msg_type` 2) has `status_code` 0, the client connects to the media URL at `msg.media_server.server_urls.all` and sends DATA_HAND_SHAKE_REQ (`msg_type` 3). Once DATA_HAND_SHAKE_RESP (`msg_type` 4) returns `status_code` 0, the client sends CLIENT_READY_ACK (`msg_type` 7) with `rtms_stream_id` over signaling, which tells the server that it is ready to receive media.

```javascript
const signalingWs = signalingConnections.get(streamId);
if (signalingWs) {
  signalingWs.send(JSON.stringify({
    msg_type: 7,              // CLIENT_READY_ACK
    rtms_stream_id: streamId
  }));
}
```